**When to allowlist Anthropic's outbound IP addresses**

Anthropic's outbound IP addresses, `160.79.104.0/21` and `153.61.208.0/20`, are the ranges its services use to connect to your systems. Allowing them is necessary in one situation only: your firewall or an IP allowlist restricts connections from Anthropic services, such as MCP connectors. Where no such restriction exists, your network configuration can stay exactly as it is.